**From a prototype script to an agent**

A prototype for a furniture workshop sends Claude single requests, each listing a remote server that holds timber stock. The developer is rebuilding it on Claude Managed Agents and wonders where that block of server details now belongs.

Both products support the MCP connector, a beta feature for reaching remote Model Context Protocol (MCP) servers, but setup differs. The Messages API takes two matching parts on each request, along with a beta header such as `mcp-client-2025-11-20`:

```json
{
  "mcp_servers": [
    {
      "type": "url",
      "url": "https://mcp.example.com/sse",
      "name": "timber-stock",
      "authorization_token": "YOUR_TOKEN"
    }
  ],
  "tools": [
    {"type": "mcp_toolset", "mcp_server_name": "timber-stock"}
  ]
}
```

In Managed Agents, the MCP server is declared on the agent, and each session supplies credentials by referencing a vault. That route is in beta on the Claude API, Claude Platform on AWS, and Claude Models on Google Cloud (Anthropic managed); Microsoft Foundry lists only the Messages API.